Most differences in the `tools` array matter on Claude models with preserved thinking, including Claude Mythos 5.1 and Opus 5.5+, because the tool set is part of the record that each thinking block's `signature` holds. One kind of tool sits outside the Claude API's comparison for a while. If no tool result, no tool-search result and no `tool_addition` has named it yet, the conversation check skips it. This conditional exemption belongs to tools marked `defer_loading`.